**Routing model requests through your own cloud account**

Some organizations need model requests to go through their own AWS or Google Cloud account. Claude Code self-hosted environments support this, with sessions using that account's credentials, but the link to Anthropic remains. Prompts, responses, and tool results continue to flow to `api.anthropic.com` as the session's event stream, and the runner keeps polling Anthropic for work. Neither the plan requirement (public beta, Team and Enterprise) nor the Zero Data Retention exclusion goes away. The two providers a runner can be configured for are Amazon Bedrock and Google Cloud's Agent Platform, previously called Vertex AI.